"Why benefits outweigh costs" is the last line of Tax & Cost Considerations in the Rebalance Rationale Memo, a template in Anthropic's Claude for Financial Advisors plugin. Its placeholder reads:

```
- Why benefits outweigh costs: [only as the advisor stated it in this conversation — otherwise "— advisor to complete"]
```

The explanation therefore comes from the advisor's own statement, and without one the template has Claude mark the line for the advisor.